Someone planning a weekend prototype might budget nothing for the first requests, expecting a sign-up bonus to cover them. With the Claude API that plan fails, because Anthropic grants no free credits to new accounts and offers no free tier to fall back on. The prototype's author needs credits from another route, such as a purchase of at least $5 USD in the Claude Console or the monthly API credits of a Claude Max, Ultra, or Team plan.